A karaoke-bar queue app has a Python back end that should hand Claude the login details itself, and its developer needs to know what belongs in the payload.

In Sign in with Claude (beta), this call is a pushed authorization request, posted as JSON to `https://auth.claude.com/v1/oauth/par`:

```python
json={
    "response_type": "code",
    "client_id": CLIENT_ID,
    "redirect_uri": REDIRECT_URI,
    "scope": "openid email",
    "state": state,
    "nonce": nonce,
    "code_challenge": code_challenge,
    "code_challenge_method": "S256",
    "client_assertion_type": JWT_BEARER,
    "client_assertion": client_assertion(),
},
```

The last two fields authenticate the app. A client assertion is a short-lived JSON Web Token (JWT) issued by the app's identity provider, and `client_assertion()` returns it from the file named in `CLIENT_ASSERTION_FILE`. A public client has no assertion and removes both fields. An app with a client secret sends `client_secret` in their place. No SDK covers this host, so the Python code posts with `httpx`.